Messages can flow from a server-provided UI iframe to the host application and from the host back to the iframe, and they are carried over the same JSON-RPC protocol that forms the base of the Model Context Protocol. This two-way channel is the bi-directional communication element of MCP Apps, according to the design accepted in SEP-1865, which was created on 2025-11-21.